**My understanding is that Anthropic's Access Transparency logs every touch on our Claude data in real time, including automated systems. Correct?**

No, on both points. Access Transparency is Anthropic's feature that records an event when its personnel read an organization's retained Claude Messages API or Claude Code content, and its events are not promised in real time: Anthropic says they arrive within 2 business days. The coverage is also narrower than you describe. The events cover access by people, and automated processing is not covered. An `anthropic_access` event in your Compliance API Activity Feed therefore reflects a read by Anthropic personnel, and it can appear up to 2 business days after that read.